Cars back up at a coffee drive-through whenever the Claude-powered ordering kiosk is slow to reply. The same company also has Claude write a sales digest overnight, where nobody is waiting. One developer is building evals for both and wonders whether to track identical numbers.

Side-channel metrics are per-case measurements logged besides output quality: output length, tool-call count, refusals, hitting `max_tokens`, format adherence for structured output, cost and latency. They are picked by what matters for the product flow under evaluation, so the two evals can differ. `/claude-api build-eval` offers this menu, asks which ones matter for the flow, and asks about any hard product ceiling, such as "must answer in under 10 s". For the kiosk, the developer states the time limit and picks latency. For the digest, output length and cost are more relevant picks.